Session endpoints in Anthropic's Compliance API, both local and remote, omit the `has_more` field that signals whether more pages exist. They return a `next_page` token instead, and a client stops paging when that token is `null`. This is the only exception: the other paginated endpoints include `has_more`, whether they use cursors (`after_id`, `before_id`) or page tokens (`page`).